To get the scorecards for a conversation in Zoom Revenue Accelerator, send GET to `/zra/conversations/{conversationId}/scorecards`, the operation `getConversationScorecardsById`. Ending the path in `interactions` returns the conversation's interactions through `getConversationInteraction`. Content analysis is retrieved the same way with the final segment `content_analysis`, and the endpoint inventory in the partner-built Zoom plugin for Claude names that operation `getConversationContentAnalysisById`.